**Q: Our schedule export was last refreshed three weeks ago. Can quote-build still use it?**

It can, provided the age is stated. When an export exists but is stale, the quote-build skill in the Claude for Manufacturing plugin tells Claude to give the shop load **as of** the export's last refresh and not as current. The skill's reason is that a load picture from three weeks ago has missed everything booked since. Citing the plugin's shared `absent-is-not-zero.md` file, it calls a stale figure presented as current the worst available outcome. In this case, the load on each work centre would be reported as it stood at that refresh three weeks back.